**Where do 28,600 MTok and 1,500 MTok come from in the Claude content moderation cost estimate?**

They follow from a handful of assumptions about a social media platform. On the input side, 1B posts per month at 100 characters each makes 100B characters. At 1 token per 3.5 characters, that is 28.6B tokens, or 28,600 MTok (millions of tokens).

On the output side, Anthropic assumes that 3% of messages are flagged and that each flagged message produces 50 output tokens. For 1B posts, this gives 1.5B tokens, or 1,500 MTok.

Two cautions apply before you reuse the numbers. They are based on the batch processing prompt in Anthropic's content moderation guide, and they might not match your actual costs.